**Plan: page the finance owner whenever `workflow_run.status_idle` says the cause was budget. Which property holds the cause?**

None does. The `workflow_run.status_idle` event in Claude Managed Agents (beta) reports only that a workflow run, the background execution of a program the agent wrote, has paused. It doesn't say why, so you can't filter on a cause taken from the event.

A pause at the session's budget does send `workflow_run.status_idle`, which makes it usable as a prompt to go and look at the budget. The budget is only one example of a cause, though. Coverage isn't complete either: when an interrupt pauses a run, there might be no event at all, so a run can be paused without your handler ever seeing `workflow_run.status_idle`.